**Q: Am I right that the handbook I upload during legal-clinic setup is what students get taught from when they onboard?**

Yes. In the cold-start interview, the professor's one-time setup for the legal-clinic plugin in anthropics/claude-for-legal, the clinic handbook is the material behind `/ramp`, the onboarding command that students run at the start of a semester. The `cold-start-interview` skill directs Claude to draw four kinds of content from the handbook: clinic procedures, case management conventions, student expectations and ethical reminders. Those are the things `/ramp` then teaches. The stated purpose is that students "get a guided walkthrough instead of a PDF they skim." A procedures doc also serves, since the interview asks for whatever the clinic gives students on day one.